To keep a long build from being abandoned over a passing API overload, give the client more attempts. An agent that uses async tools on the Claude Messages API keeps sending requests while its slow calls are in progress, and a request that fails for good ends Anthropic's Python loop. The Python SDK's default of 2 retries leaves too little margin, so that loop uses 10. The constructor argument is `max_retries`:

```python
client = anthropic.Anthropic(max_retries=10)  # default: 2
```

The loop still ends if the last retry fails or the SDK doesn't retry that error.